**I figured changing the model on a Claude Tag channel only matters for the next session. Right?**

Not quite. The `model` setting is the default model for running sessions as well as new ones. In the Claude Tag API (beta, Claude Enterprise organizations only), it accepts a model ID or a model line such as `opus`, up to 128 characters, and the value must be one that your organization can use with Claude Tag.

```json
{"settings": {"model": "opus"}}
```

The nearest level with a value wins: the channel, then its workspace, then the organization's Slack defaults. If none of them sets a model, the setting is `null`, which means the product's default model is used.